Lucía, a graduate student in ecology, uses Claude in her terminal to write analysis scripts for her field data. A labmate asked which model she works with, and she realized that she had never given it any thought. She had assumed that part was fixed and out of her hands.

Claude Code supports model configuration, meaning that the model is something she can configure in the product. Claude Code is Anthropic's tool for writing, reviewing, and shipping code with Claude from the terminal, and it is what Lucía is already running. To learn how to configure the model, she should open "Claude Code model configuration," an article in the Claude Code collection of the Claude Help Center.